**Q: We run Automox at work and I'm curious about hooking it up to Claude. Day to day, what sort of jobs could I hand over just by typing a request?**

The Claude marketplace listing for the official Automox MCP server names six kinds of work that you can do by asking Claude. You can manage devices, check compliance posture and run policies. You can also prepare for Patch Tuesday, browse the worklet catalog and drive Splashtop remote-control sessions. The listing follows these with "and more", so the six are examples and not the full extent. The server ships as a Claude Desktop Extension, and it works by connecting Claude to your own Automox environment.